Arriving at 1-3 specific improvements to try in the next sprint takes some groundwork. The team is first reminded of the goal in an atmosphere of psychological safety, then collects what went well, what went badly and what was confusing, and looks through that for patterns and root causes. After the improvements are chosen, the facilitator ends by thanking everyone for their honest feedback. Those five steps, named set the stage, gather data, generate insights, decide actions and close, form the retrospective format in the stakeholder-update skill of Anthropic's product-management plugin.